**Q: I'm drafting my first protocol with the Clinical Trial Protocol skill from Anthropic's anthropics/healthcare GitHub repository. Where do I explain how we'll find participants and keep them enrolled?**

That belongs in Section 5.5, "Strategies for Recruitment and Retention," of the NIH/FDA clinical trial protocol template bundled with the skill. The template asks you to identify your general strategies for participant recruitment and retention there. You don't have to put every detail in the protocol itself. Section 5.5 may point to a separate, detailed recruitment and retention plan in the manual of procedures (MOP), and plans that apply to a single site could be written into a site-specific standard operating procedure (SOP).